**When the Claude apps gateway loads its configuration**

Configuration for the Claude apps gateway is loaded a single time, when the process starts. Someone who edits `gateway.yaml` while the gateway is serving will see no change in behavior, because the running process keeps the settings it read at launch. The moment of reading is the startup command, which takes the file's path through the `--config` option:

```bash
claude gateway --config /path/to/gateway.yaml
```